**Type hints and docstrings as the basis of MCP tool definitions**

Type hints and docstrings do real work in a Python Model Context Protocol (MCP) server, because the definitions of its tools (functions the LLM can call) are produced from them automatically. A developer building `get_alerts` or `get_forecast` for a weather server therefore has an easier time both creating the tools and maintaining them later. The component responsible is the `MCPServer` class of the Python MCP SDK (2.4.0 or higher), imported with `from mcp.server import MCPServer`.